**Porting guide: moving a Claude Admin API script between SDK languages**

Scripts that audit API keys, adjust workspace access or handle onboarding and offboarding are the usual reason to use the Admin API, the programmatic alternative to administering an organization by hand in the Claude Console. Such a script often starts in Python and later moves into a service written in another language.

The reference version below calls the organization info endpoint:

```python
import anthropic

client = anthropic.Anthropic()

organization = client.organization.retrieve()

print(f"id: {organization.id}")
print(f"name: {organization.name}")
```

**What changes: the spelling of the entry point.**

| Where | Admin API entry point |
| --- | --- |
| Python SDK | `client.organization` |
| C# and Go SDKs | `client.Organization` |
| Java and Rust SDKs | `client.organization()` |
| PHP SDK | `$client->organization` |
| `ant` CLI | `ant organization` |

**What stays: where the credential comes from.** The script passes no secret to the constructor. The default client looks in `ANTHROPIC_API_KEY` for an Admin API key or in `ANTHROPIC_AUTH_TOKEN` for an access token. If both hold values, the key is the one sent, so run `unset ANTHROPIC_API_KEY` when the token is the credential you intend.

**If the port sends HTTP requests directly,** it sets the header itself. A Console Admin API key (`sk-ant-admin...`) may travel in `x-api-key` or in `authorization: Bearer`, and so may a personal key or service account key scoped to the organization. An access token with the `org:admin` scope goes in `authorization: Bearer`. The header doesn't widen what a key can do: the service-account, federation-issuer and federation-rule endpoints take only the token, as do sensitive actions in a Claude Console organization by default.